**Q: Would Workload Identity Federation make sense for experiments on my laptop, and can I just switch it on from my code?**

It's aimed elsewhere, and code alone doesn't enable it. Workload Identity Federation (WIF) is for code in CI, on a server, or in a cluster, where an identity provider gives the workload a signed token saying what it is. An organization admin sets up WIF in the Claude Console, following the setup guide for the identity provider in use, such as the one for GitHub Actions. For work on your own computer, sign in with the `ant` CLI, which also provides a short-lived access token for one workspace:

```bash
ant auth login
```